**Glossary of identity names to check in a self-hosted Claude Managed Agents upgrade**

These entries apply to upgrades from 0.17.0 or earlier. Agent tokens are the tokens that the server issues for agents and that your own services may verify.

**`sub`**: An agent token claim whose format changes in the new release, where it ends with `/issuers/<tenant>/agent/<agent-id>` and `<tenant>` is normally `default`. A deny rule written for the old format silently stops applying. A rule that can't avoid `sub` should match its current value and the new format.

**`agent_id`**: The claim to match in place of `sub`. A service that trusts several issuers matches `iss` alongside it.

**`nbf` and `iat`**: The new release adds `nbf` and sets it 15 seconds before `iat`, so lifetime limits are measured from `iat`. The old release sends no `nbf`, which means a verifier shouldn't require it while a rollback is possible.

**`name` and `subject_claim`**: The server records a resource's owner as the issuer entry's `name` plus the caller's subject, the ID that `subject_claim` selects. When an issuer moves to HTTPS, the provider, the `name` and the subjects must stay the same, or callers can lose their own resources or take over someone else's. Confirm first that every caller has the same subject at the HTTPS address. If any differs, stop and follow the documentation in the new archive.

**`actor_iss`, `from: creator_issuer`, `principal.issuer`**: Three places where your services may match the issuer's URL: an agent token claim, headers filled with that setting, and callback requests for short-lived tokens. The rules and grants of your own authorization service are a fourth place. Add the HTTPS URL to every such rule before switching, because a missed deny rule stops applying without any warning.